Connector text that Claude passed through a file, a behavior in some organizations, stops at 10,000 bytes per `[Text from file ...]` entry in a default remote session transcript from the Claude Enterprise Compliance API. Chat messages count differently, with a 10,000-character default controlled by `tool_result_max_chars`. For a remote (cloud) session, request more of each entry with `tool_result_max_bytes=-1`:

```bash
curl --fail-with-body -sS -G \
  "https://api.anthropic.com/v1/compliance/apps/sessions/remote/cse_01WpQrStUvXyZaBcDeFgHjK6/messages" \
  -H "x-api-key: $ANTHROPIC_COMPLIANCE_ACCESS_KEY" \
  -H "anthropic-version: 2026-10-21" \
  --data-urlencode "tool_result_max_bytes=-1"
```